**Shell commands and permission prompts in Claude Code 2.1.287**

Claude Code, Anthropic's agentic coding tool, can run shell commands through its Bash tool, and allow rules and hooks can let commands run without asking. Version 2.1.287 changed two cases so that certain shell writes stop for a person.

The first case concerns files that Claude Code's file tools refuse outright: the Anthropic profile store and the host credentials file. From 2.1.287, a whole-tool `Bash` allow rule (one that allows the Bash tool as a whole) or an allowing hook no longer runs a shell write to either file. It produces a prompt instead.

Symlinks are the second case. A link committed to a repository can send a write somewhere other than the path in the command. When a shell write passes through a repo-committed symlink onto a sensitive file, or out of the working tree, Claude Code names where the write lands and waits for a person. This also holds on lines with a `~` target.

The order of waiting permission prompts changed in the same release. They show oldest first, so a newly arrived prompt no longer covers the one being read. Prompts with a countdown are the exception and still open on top.

Windows received two shell changes. Denying the Bash tool can also turn off the PowerShell tool, which leaves Claude with no shell tool, and 2.1.287 added a startup warning for that situation. The Bash tool also became faster on Windows, because a subshell that ran before every command was removed.